**Q: Does the SDK block bad sites by default when the model navigates, or do I need to write something?**

There is no default blocking. The Anthropic TypeScript SDK ships no URL policy for its beta browser toolset (`browser_toolset_20260801`), and if you leave the `urlPolicy` option unset, `navigate` goes unchecked.

`urlPolicy` is a function with the shape `(ctx, url) => void` that examines the address of each `navigate` call before your driver gets it. To refuse the call, throw: an exception from the policy is the refusal. The policy sees only the address the model asks for, not a redirect, a subresource or a navigation started by a page, so intercept requests in the driver as well.